Google Cloud's two Claude offerings, Claude Models on Google Cloud (Anthropic managed) and Claude Models on Google Cloud (Google managed), share the Claude API's ID format for the 4.6 generation and later. They diverge only for older models. There the Google managed offering uses:

```text
claude-{name}-{major}-{minor}@{YYYYMMDD}
```

The Anthropic managed offering stays with the Claude API format, in which a hyphen precedes the date, as in `claude-haiku-4-5-20251001`.